Code that reads a Claude API server-sent events stream never has to assemble a server tool's result from pieces, because one `content_block_start` event holds the entire result block and no deltas follow. The call that precedes it does come in parts. For a server tool Claude invokes directly, `input_json_delta` events follow an opening `content_block_start`, the pattern used for client `tool_use` blocks. The block built from those events is `server_tool_use`.